**The prompt after auto mode blocks a command**

The prompt that Claude Code shows after auto mode, one of its permission modes, blocks a command was improved in version 2.1.348 on December 15, 2026. Commands containing pipes or `&&` could now be allowed for the whole session from that prompt. Previously such commands could be allowed only once.